When cost per result climbs or ad results fall, a user might type "CPA went up" or "why did results drop". An explanation can be drawn from exports covering two periods, or running day by day, taken from Google Ads, Microsoft, Meta or LinkedIn. PaidSync.ai's Claude marketplace listing gives this diagnostic task to ads-drop-diagnosis, one of the skills in its Google Ads and Meta Ads Skills plugin.